**I normally wrap API calls in a retry loop. Is that useful for the 402s and 403s from Claude linked billing?**

Mostly not. In linked billing (Claude Platform OAuth, beta), sending the same request again after a `402` or `403` doesn't help as long as the cause lasts, so find and fix the cause first.

A brand-new connection is the exception. A connection is the record tying a customer's Claude organization to one of your user profiles. It usually works immediately, but it can take about 10 seconds after the code exchange. If you get `user_profile_billing_not_authorized` on a connection that new, wait until about 10 seconds have passed since the exchange, then send the request once more.